An event-ticketing site starts its "Sign in with Claude" flow by submitting a form to its own back end. The site's Content Security Policy includes `form-action 'self'`, a directive that limits where forms may go. The developer assumes this covers the new button, because the form's action is a route on the same site.

One entry is missing. With Claude Platform OAuth (beta), the site's route redirects to `https://auth.claude.com`. When the Claude button is a `<button type="submit" class="claude-button">` inside a form and the policy has a `form-action` directive, that address must be added to the directive:

```
Content-Security-Policy: form-action 'self' https://auth.claude.com
```

The redirect is the reason for the entry. Displaying the button needs no Anthropic host in the policy, since the logo is held in the button's own HTML.